Tanium Atlas is the AI-powered intelligence layer of Tanium. According to the Claude Marketplace listing for Tanium Cloud, Atlas lets a single operator control millions of devices in seconds by using natural-language prompts, and drive outcomes across three areas: endpoint management, exposure management and security operations. The listing adds that Atlas "gives one person the data, guidance, and reach that once took an entire team."